Screen space is tight for a student coding on a small laptop, and he wants the cache state in a few characters. The `prompt_cache` object that Claude Code (v2.1.251 or later) sends to a status line script on stdin has many fields, but a short status line usually shows one or two. `warm` and `hit_ratio` summarize the state most directly: `warm` says whether the cached prefix is still within its lifetime, and `hit_ratio` is cache reads as a fraction of all input tokens this session.

```bash
input=$(cat)
echo "$input" | jq -r 'if .prompt_cache then "warm:\(.prompt_cache.warm) hit:\(.prompt_cache.hit_ratio // "-")" else empty end'
```

He can leave the remaining fields out of the bar, because Claude Code shows the same statistics in the terminal on the `/usage` command's `Prompt cache (main)` line.